Amazon Bedrock was the route Postman used to integrate Claude. Anthropic's case study says Postman went from model evaluation to a production-ready integration in hours, with no infrastructure rebuild required. CEO Abhinav Asthana explained: "We were already using Opus 4.6, and Sonnet shares much of the same capability profile, so adding it didn't require rebuilding anything." He said that getting up and running was "a matter of hours, not weeks."